**Why a queued refresh job can cut off billing**

Imagine a refresh job that fails with an unknown outcome and goes back on a queue to run five minutes later. If the first attempt succeeded, the job now carries a token that `auth.claude.com` already replaced, because each Linked billing refresh replaces the refresh token it receives. Arriving more than 30 seconds late, that duplicate earns `invalid_grant`. The connection ends, all its tokens are revoked, and billing for the customer stops until they link again; their status reads **Unlinked**. Linked billing belongs to the Claude Platform OAuth beta, so this behavior may change.